**Q: I do refining and supply analysis, so current prices alone won't get me far. What else does the OilPriceAPI plugin give Claude?**

A: The OilPriceAPI listing in the Claude marketplace names seven kinds of data and features beyond live spot prices. For price analysis, there are historical data and futures curves. Refining spreads are included, which bears directly on refining work, and on the supply side the plugin offers rig counts and OPEC production. The last two items are price alerts and multi-commodity market briefs. All of these come from the same MCP server (the tool server that Claude connects to) as the spot prices. The listing says a free API key from oilpriceapi.com unlocks everything, while the keyless demo mode has a limited commodity set.